A proof test in the pull request review crew (anthropics/claude-quickstarts) is the failing test that proves a bug. On a later push, each earlier proof test runs again on the new head with no model call. If it now passes, the comment says the bug was fixed since; if it still fails, the finding stays. A finding whose test no longer runs reads "its test no longer runs here; a person decides", leaves the exit code and still counts for people. A finding that was never proven stays in the folded list, with no test run again.